**Q: I set up scvi-tools a while back and want to bring it up to date. How do I do that, and is there a way to refresh the related libraries in the same step?**

There is a command for each case in the scvi-tools environment setup reference that ships with the bio-research plugin (repository anthropics/knowledge-work-plugins). To move only scvi-tools to its latest version, run:

```bash
pip install --upgrade scvi-tools
```

To upgrade it together with its dependencies, name them all in one command:

```bash
pip install --upgrade scvi-tools scanpy anndata torch
```

The second form covers scanpy, anndata and PyTorch (the `torch` package). The reference lists minimum versions for these as scvi-tools 1.0.0, scanpy 1.9.0, anndata 0.9.0 and torch 2.0.0.